**Q: I strip bearer tokens from what my MCP tools return. Are results the only place to watch when self-hosted Claude Managed Agents calls us?**

There is a second place: tool descriptions. An MCP server that a self-hosted Claude Managed Agents deployment calls must keep tokens out of both its tool results and its tool descriptions. Your filtering of results handles the first half, so also review the text that describes each tool and make sure that no token appears there. The access token that arrives with a request, which the deployment obtained by trading a workload authorization grant at your authorization server, is something to verify or introspect before you act, and it belongs in neither place.